**Briefing: Custom UI and SDK Upgrades in the Zoom Plugin's Android Guide**

*What the guide is.* "Android Common Issues" is a short troubleshooting page in the meeting-sdk skill of the Zoom plugin for Claude. The plugin is partner-built and is published in the GitHub repository anthropics/knowledge-work-plugins. The page numbers four Zoom Meeting SDK problems:

1. Init succeeds, join fails immediately
2. Works in sample, fails in app
3. Custom UI instability
4. Version drift breakage

This briefing summarizes items 3 and 4.

*Custom UI instability.* The guide's advice for an Android app whose custom meeting interface is unstable begins with the default interface: validate default UI parity first. The next step is to re-check the ordering of event registration before rendering operations. The guide also tells developers to guard against user stream references that are null or that arrive late.

*Version drift breakage.* For an app that breaks because of drift in the SDK version, the guide recommends rebuilding against a pinned SDK version, meaning one fixed version. Interfaces that were renamed should be revisited in the API reference map. After an upgrade, three areas are named for re-testing: breakout, raw data and advanced feature modules.

*How the two differ.* The custom UI checks concern what the app does at run time, namely when events are registered and whether stream references are valid. The version drift checks concern the build, the names of interfaces and testing after an upgrade.